**Does `ant` only print JSON? I'd like other output shapes depending on whether I'm scripting or browsing.**

It prints several formats. The Anthropic CLI (`ant`) has a global `--format` flag with seven accepted values: `auto`, `json`, `jsonl`, `yaml`, `pretty`, `raw` and `explore`. The default is `auto`, which gives indented JSON. The value `explore` differs from the rest, as it opens an interactive TUI (a text-based interface in the terminal).

```sh
ant models list --format json
```

One behavior qualifies that default: at a terminal with no `--format`, list and retrieve commands open `explore`, and so does `stream` before `ant` 2.17.0. For scripts that read lists or streams, choose `jsonl`.